**TODOs 1–2 and `scorecard.json` in Research Desk troubleshooting**

TODOs 1 and 2 in Anthropic's Research Desk workshop for Claude Managed Agents send the `user.message` event (`src/lib/orchestrator.ts`) and connect the event stream (`src/app/api/desk/stream/route.ts`). If saying hello to the agent does nothing, these stubs are unfilled, and the dev-server log shows the TODO error; `npm run dev` needs a restart once they are written. `scorecard.json` is the file an analyst session writes. When a scorecard is missing from the table, its session produced no valid `scorecard.json`, and the dispatch card shows the failure.